The advisor strategy in Claude Managed Agents, as Shahboz Ibragimov of Anthropic's Japan team uses it, pairs his Sonnet-based email reply agent Henji with Opus as an advisor. When Henji asks for advice, the advisor reads what Henji has done so far and sends back one of three things: a plan, a correction or a stop signal. Henji then finishes the draft for Ibragimov's review.